The Forward Projections part of `report-template.md`, the equity research report template of the initiating-coverage skill in the equity-research plugin of Anthropic's anthropics/financial-services GitHub repository, calls for forecasts covering 3-5 years. It centers on a table named Projected Financial Model, whose columns are the estimate years 2025E, 2026E, 2027E, 2028E and 2029E. The rows give revenue with its growth %, gross profit with its margin %, EBITDA (earnings before interest, taxes, depreciation and amortization) with its margin %, and free cash flow (FCF) with FCF margin %. Dollar amounts are shown in millions.